Rosa runs operations at a furniture importer. To answer one question about a delayed shipment, she copies email threads, calendar notes and spreadsheet contents into a Claude chat by hand, and she repeats the chore every week.

The Microsoft 365 connector removes that step. Once it is connected, Claude can search, analyze and act on her Outlook email, her calendar and her OneDrive files. Because Rosa signs in with the account that her company issued, a work or school account, SharePoint and Teams are included as well. She asks Claude for what she needs, such as the latest status of the shipment, and Claude pulls the right information or takes the action. With a work or school account, actions such as sending email depend on whether her admin has enabled write tools.